# Worked Example: Enabling One Group Chat in the Claude Code iMessage Plugin

Suppose you want the assistant to answer in one iMessage group. The Claude Code iMessage plugin leaves groups off by default, and each one is opted in individually by its chat GUID, an identifier of the form `iMessage;+;chat…`.

Messages.app does not display that GUID. You can read it from the `chat_id` field in the output of the `chat_messages` tool, or from the server's stderr log when it drops a group message. Say it turns out to be `iMessage;+;chat123456789012345678`.

The trigger comes before the opt-in. iMessage has no structured @mentions: the `@Name` highlight is presentational styling, and nothing in `chat.db`, the Messages database, marks it as a mention. With the default `requireMention: true`, a `mentionPatterns` regex match is the only trigger, and without at least one pattern no message will ever match.

```
/imessage:access set mentionPatterns '["^claude\\b", "@assistant"]'
```

Now enable the group. The GUID needs quotes, since semicolons are shell metacharacters.

```
/imessage:access group add "iMessage;+;chat123456789012345678"
```

Two flags change who or what triggers the assistant. `--no-mention` makes it process every message in the group, and `--allow` limits triggering to the listed members.

```
/imessage:access group add "iMessage;+;chat123456789012345678" --no-mention
/imessage:access group add "iMessage;+;chat123456789012345678" --allow +15551234567,friend@icloud.com
```

When the group should no longer reach the assistant, disable it:

```
/imessage:access group rm "iMessage;+;chat123456789012345678"
```